**A frozen worker doesn't mean idle code**

When code inside a sandbox has been compromised, it can freeze the worker while it continues to run and to use the sandbox's network access. On a self-hosted Claude Managed Agents server, that makes a pause unreliable as the only response. If you think a sandbox is compromised, or if a minute has passed and its session hasn't left `pausing`, stop the sandbox yourself rather than waiting on the pause.